The week after a rollout, tickets start arriving at Hannah's help desk. One accountant can't find Claude in Office at all. A project manager sees it but it won't connect. A third person seems to be running on old settings. Hannah needs a way to find out what went wrong.

The Claude for Microsoft 365 Install plugin, which deploys the Claude Office add-in with direct cloud access, includes a command for this:

```
/debug
```

It diagnoses deployment issues. The plugin's listing in the Claude marketplace names three: stale config, connect failures and a missing add-in. Each of Hannah's tickets lines up with one of them. The accountant has a missing add-in, the project manager has a connect failure, and the third person may have stale config. She runs `/debug` to diagnose them.